**Q: We wrote a pile of permission rules and hook matchers back when the tool was called `KillShell`. I assume we have to rename them all before upgrading our Python Agent SDK app?**

You don't have to. The tool that stops background tasks is now named `TaskStop`, but its earlier names, `KillShell` and `KillBash`, are still accepted. They work in permission rules, in hook matchers, and in three `ClaudeAgentOptions` fields of the Python Agent SDK: `tools`, `allowed_tools` and `disallowed_tools`. An option like this one therefore still refers to `TaskStop`:

```python
options = ClaudeAgentOptions(disallowed_tools=["KillShell"])
```

For new configuration, `TaskStop` is the current tool name to write.